**Troubleshooting: Upload File on the Claude API (`POST /v1/files`, beta Files endpoints)**

*The upload returns HTTP 400 and the cause is unclear.*
The status alone does not separate the causes, because all five error codes specific to Upload File share status 400. Read the value of `error.details.error_code` in the response body. The method's own codes are `claude_code_key_creator_not_member`, `cmek_key_disabled`, `cmek_key_network_blocked`, `organization_on_hold` and `storage_quota_exceeded`.

*The failure matches none of those five codes.*
Upload File, like any other Claude API method, can also return the general HTTP errors. Error handling has to cover those as well as the five listed codes.

*The stored file is called `unnamed` plus an extension.*
The form part that carried the file had no `filename`, or had an empty one. In that case the Claude API substitutes `unnamed` and adds the extension for the file's stored `mime_type` when it is known. Set a `filename` on the part to get a meaningful name.

*The directories are missing from the stored name.*
This is expected. Only the last path component of the part's `filename` survives, so `exports/2025/data.csv` becomes `data.csv`.

*A file that was uploaded earlier is no longer available.*
Check whether the upload included `expires_in_seconds`. That optional value counts seconds from upload, and at the end of the period the file expires and its bytes are permanently unavailable.

*A lifetime of ten minutes or of one year is wanted.*
Neither is allowed. The value of `expires_in_seconds` must be at least 3600 (one hour) and at most 7776000 (ninety days).